Omitting `thinking` and `redacted_thinking` blocks is the fix for a 400 that can arise when a new message thread (beta, Claude Messages API) is created with changed `system` or `tools`. The problem affects models where such a change invalidates earlier thinking blocks, Claude Opus 5.6 and Claude Sonnet 5.5 among them. Every block of both types has to be left out of the conversation in the create request. The cost is that the model answers without that earlier reasoning.